Claude Fable 5.2 and Claude Mythos 5.2 need fresh tuning of the effort parameter, which controls token spending. Sweep the levels on your own evals instead of reusing Claude Fable 5.1 settings. At `high` and above, give `max_tokens` a large value, because it is a hard limit on thinking and response text combined. Reply length hardly moves with effort on these models, so adjust length and tone through the prompt.